# Budget memo: forecasting input spend under prompt caching

**Scope.** Our document Q&A service sends one 200k-token document plus a short question to the Claude Messages API, with the document cached through a `cache_control` breakpoint. The forecast needs four line items.

| Item | Usage field | Rate against base input price |
|---|---|---|
| Cache write, 5-minute TTL (lifetime) | `cache_creation_input_tokens` | 25 percent more |
| Cache write, 1-hour TTL | `cache_creation_input_tokens` | 2x |
| Cache read | `cache_read_input_tokens` | A fraction, with a multiplier per model |
| Uncached input | `input_tokens` | Regular price |

Writing the 200,000 tokens once costs as much as 250,000 base-price tokens at the 5-minute TTL, or 400,000 at the 1-hour TTL. The read rate has to be looked up for whichever model we run, because no one figure covers all models.

**No line for breakpoints.** A prompt may define up to 4, they carry no fee, and adding or removing one doesn't move the price. Only the amount of content cached and read matters, alongside uncached input.

**Volume must be summed.** The `input_tokens` field reports just the uncached tokens after the last breakpoint, so it typically looks far smaller than what was sent. Cost and rate limit analysis both depend on the full breakdown:

```text
total_input_tokens = cache_read_input_tokens + cache_creation_input_tokens + input_tokens
```

**What a healthy request looks like.** With the document already cached and a 50-token question, the response shows `cache_read_input_tokens` at 200,000, `cache_creation_input_tokens` at 0 and `input_tokens` at 50, which adds up to 200,050. We will chart the read and creation fields over time, since those two show whether the caching strategy is effective.